**Is it the server or the tool name?**

When Claude Code says the MCP tool passed via `--permission-prompt-tool` was not found, two checks separate the causes. For the name, compare what you passed with the server's actual tool name, which follows the pattern `mcp__<server>__<tool>`. For the connection, you need the `mcp_servers` field in the line with `"subtype":"init"`, where a working server has the status `connected`. You get that line by running the same `claude -p` command again with these flags appended:

```bash
--output-format stream-json --verbose
```